**Several people in our workspace can upload Agent Skill versions. Should staging and prod reference the Skill the same way?**

Treat them differently. In the `container` parameter of a Claude Messages API request, leaving out a Skill's `version` has the same effect as `"latest"`: the request runs the newest version. A version uploaded by anyone in the workspace then changes what your production agents run, immediately. For production, pin a specific version, for example `"version": "skver_01AbCdEfGhIjKlMnOpQrStUv"`, so that Skill updates never alter deployed behavior. For development, where you want each new upload picked up automatically as you iterate, use `"version": "latest"`.